**Does Nimble say anything about compliance, or whether it's meant for more than small experiments?**

Nimble addresses both points in one short line. Its listing in the Claude marketplace describes the product as "SOC 2 compliant and built for production scale." The compliance standard named there is SOC 2, and the intended level of use is production. Both statements are the listing's own description of Nimble, a connector that provides real-time web search and extraction for AI agents and can be added to Claude from its marketplace page on claude.com.